**Thinking omission and the no-gap rule**

Thinking omission on a Claude model with preserved thinking has three permitted shapes: the oldest blocks, the newest blocks, or every block. Nothing may be taken from between blocks you keep. Each block records which one it was produced after, so a hole makes the blocks beyond it invalid. Skipping only some of the empty-looking blocks is one way to create such a hole. Whatever you leave out of the Claude API request is reasoning that Claude loses, and a block that has been left out stays out.